**Q: Which API field corresponds to "Allow 'Always allow' for connector tools", and does it only affect Cowork?**

The field is `cowork_mcp_always_allow_enabled`, part of the Compliance API response from `GET /v1/compliance/organizations/{organization_id}/settings`. Despite the `cowork_` prefix, it reaches further: it applies to Cowork, cloud sessions, and unified Chat and Cowork.

The value reports whether members can choose "Always allow" for connector tools that can make changes. One exception matters when you interpret a false result: scheduled tasks can still run these tools without approval. False therefore means members lack the "Always allow" option, not that every call to such a tool gets an approval prompt.